**`Model isn’t available` and `Server error` on Auto mode turns**

In the Code tab of Claude Desktop on third-party (3P), these messages can result from an LLM gateway, or the provider behind it, rejecting requests for the provider's Auto mode review. `Model isn’t available` corresponds to a `404`; a task words it as `This model isn’t available`. `Server error` corresponds to a `500` with a `request-id` header and appears after about three minutes of retries; the task version is `Claude is temporarily unavailable. Try again in a moment.` None of these messages names Auto mode.